For vital signs, the clinical-note-extract skill in Anthropic's anthropics/healthcare repository sets these default plausibility ranges, used when the schema omits `range`: heart rate 20 to 300 bpm, systolic blood pressure (BP) 40 to 300 mmHg, diastolic BP 20 to 200 mmHg, temperature 30 to 45 °C or 86 to 113 °F, and SpO2 40 to 100%. They are sanity bounds rather than normal ranges, and a value beyond them is flagged, not dropped.